**We manage our organization in Claude Console and have Admin API keys, so we can use the connector approval endpoint too, right?**

No. The Connectors API, which includes Approve Connector Request (`POST /v1/organizations/connector_requests/{directory_connector_id}/approve`), is a beta that only Claude Enterprise organizations can use. Claude Platform organizations, meaning those managed in Claude Console, are excluded. A second exclusion covers organizations with HIPAA readiness enabled, so being on Claude Enterprise is not enough if that setting is on. For an eligible Claude Enterprise organization, the endpoint enables a directory connector that members asked for and approves everyone waiting on it, provided that the call carries the header `anthropic-beta: ce-connectors-2026-09-16`.